`legal-clinic/references/plausibility-bands/CA.md` is a reference file in Anthropic's claude-for-legal GitHub repository. It belongs to the legal-clinic plugin, titled Claude for Law School Clinics, and lists rough plausibility ranges for legal deadlines. One table covers California deadlines and a second covers federal ones. The federal table is always loaded alongside whichever state's bands are in use. The ranges are approximate windows for sanity-checking a due date, not computed deadlines.